The accuracy principles in the data-visualization skill of Anthropic's Data Analyst plugin include three rules on scales, uncertainty and labels. When multiple charts are compared, their panels use the same axis range. When data is uncertain, the chart shows it through error bars, confidence intervals or ranges. Axes are labeled, under the instruction "Never make the reader guess what the numbers mean".